Transcripts, Safety Cases, and your team's responses can all outlast the storage destination of the Amazon S3 bucket that holds them. In Enterprise Frontier Safeguards (EFS, beta) customer-owned storage on Claude Platform, deleting the destination ends Anthropic's use of the bucket but takes nothing out of it. Whoever has access to both the bucket and its key can still read what's left. Before anyone uses the bucket for customer-owned storage again, empty it, and include earlier file versions in that cleanup.